**Which tool tests and debugs an MCP server?**

A developer who has written a Model Context Protocol (MCP) server and wants to test it or track down a fault can work in a browser, from a script, or in an interactive terminal session without fetching three separate tools. One package covers all three settings, with Web, CLI and TUI clients reached through one binary. That package is `@modelcontextprotocol/inspector`, and the tool it contains is the MCP Inspector, the reference developer tool for this job.